"What still needs my sign-off?" asks Priya, who heads a sales team and suspects that her staff's claims have piled up while she was travelling. The Payhawk plugin for Claude answers that for managers and approvers. It shows them everything waiting on them. For any one item, the approver can review the expense together with its documents and its policy context, and then either approve it or return it, all without leaving Claude. Priya could ask for her queue, look at a hotel claim beside its receipt, approve it, and return another that looks incomplete. Payhawk's listing says these actions respect the organization's approval workflows, spend policies and roles.